Agent Mode, Postman's Claude-powered assistant for automating API workflows, can save individual developers up to 1,150 hours per year by Postman's own estimate. Postman translates that into nearly $1 million in annual cost savings for a 10-person team. Both numbers appear in Anthropic's case study on Postman, and the hours figure is stated as an upper bound.